**Raw data memory mode fields in `ZoomVideoSDKInitParams`**

`videoRawDataMemoryMode`, `shareRawDataMemoryMode` and `audioRawDataMemoryMode` are three members of `ZoomVideoSDKInitParams`, the struct used to initialize the Zoom Video SDK for Linux. All three have the type `ZoomVideoSDKRawDataMemoryMode`. Because there is one field for video, one for share and one for audio, the raw data memory mode is set separately for each kind of media.

```cpp
ZoomVideoSDKRawDataMemoryMode videoRawDataMemoryMode;
ZoomVideoSDKRawDataMemoryMode shareRawDataMemoryMode;
ZoomVideoSDKRawDataMemoryMode audioRawDataMemoryMode;
```